A medical writer has been asked for a complete study plan for a new drug, and her manager wants to know in what order the parts will arrive.

Full Protocol Mode of the clinical-trial-protocol-skill, in Anthropic's anthropics/healthcare repository, sets that order. Step 0 collects the device or drug information, and Step 1 researches similar protocols. The writing follows:

- Step 2, Protocol Foundation, generates protocol sections 1-6 (foundation, design, population).
- Step 3, Protocol Intervention, generates sections 7-8 (intervention details).
- Step 4, Protocol Operations, generates sections 9-12 (assessments, statistics, operations).
- Step 5, Generate Protocol, creates a professional file ready for stakeholder review.

The README explains that modular development helps the skill stay within output limits. The workflow pauses after Step 4 so the writer can review the draft. The result remains a preliminary protocol, without FDA or IRB approval.